**Q: New to this. The term "failure taxonomy" came up for our `/claude-api hillclimb` report. What is it, and do I always need one?**

It is a count of an eval's zero scores by cause. For a Claude-powered app, the failures are split into four groups:

- refusals
- harness or serving errors
- timeouts
- genuine capability misses

You include it in the hill-climb's final report whenever the zeros have mixed causes. The reason is that one overall failure rate hides the mix. A rate made up largely of timeouts and serving errors looks identical to one made up of genuine misses, and only the per-cause counts let a reader tell them apart.